**MCP authentication notice and MEMORY.md truncation warning**

The "N MCP servers need authentication" startup notice in Claude Code changed in version 2.1.268 (September 10, 2026): each server was announced once instead of at every launch. The MEMORY.md truncation warning was improved in the same release. It began saying how many lines were cut from the file and where the cut started.